Knowing that a database contains revenue fields differs from knowing which of them is the true source of truth for a specific business context. The data integration company Matillion planned to give its AI assistant that second kind of knowledge, covering each customer's data landscape and business terminology, by capturing semantic information from documentation, data catalogs and existing pipelines. The assistant is Maia, built on Claude. In Anthropic's case study, Matillion's Chief of AI and Data Science, Julian Wiffen, called this the next challenge and said Anthropic's models would be key to it.